**Worked example: two crypto questions and the Blockworks plugin**

Suppose a user has added the Blockworks plugin from the Claude plugin marketplace. The plugin offers Blockworks' crypto research and market data, and its Blockworks component is a connector to `mcp.blockworks.com`. The user brings two questions.

**First question: "What are this protocol's fees?"**

Fees are a market metric, and the plugin's `crypto-research` skill is described for this case. The skill answers crypto questions using Blockworks data and is meant for requests about metrics like price, TVL (total value locked), fees or revenue. Had the user instead asked about a token unlock, a governance proposal, an exchange, a fund, a protocol or a crypto asset, the question would still fall within the skill's stated uses.

**Second question: "How do these two protocols compare on revenue, and what governance proposals has each one had?"**

Here the request has more than one part and sets two subjects side by side. That matches `crypto-analyst`, the plugin's crypto research analyst agent, which handles multi-part questions about assets, protocols and markets and is intended for comparisons and deep dives. It works from both Blockworks documents and Blockworks datasets.

**How the questions relate to the plugin's coverage**

The revenue half of the second question corresponds to the asset, protocol and market datasets that the plugin can query. The governance half corresponds to its search over research, news and governance documents. Two further abilities went unused in this example: reading Blockworks' monitoring coverage of industry developments, and reading the user's watchlists.